**My agent on self-hosted Claude Managed Agents can't push its work. I'd also like it to tag releases and clean up old branches. How?**

Pushing is off until you set `git.allowed_push_refs` (`CMA_GIT__ALLOWED_PUSH_REFS`), which has no default. It lists the branches that agents may push to, each written under `refs/heads/`. An entry with a trailing `/`, such as `refs/heads/agent/`, permits every branch beneath it. Any other entry, such as `refs/heads/staging`, permits only that branch.

Tagging and cleanup can't be done through an agent's push. Whatever you list, the server always refuses a push that deletes a branch or modifies anything other than a branch, tags included. Handle those jobs outside the agent's pushes.